**Cloud session commits in Claude Approvals conditions**

Claude Approvals has no way of knowing which person's cloud session produced a commit, and any account with write access can direct a cloud session to commit whatever code it chooses. This matters for policies in `.claude/approvals.yml` that test authorship. On github.com, a commit made and signed by a cloud session can satisfy `bot:claude` in a condition on `pr/authors`, the pull request's known authors. The same item can match Claude's apps. A match on `bot:claude` therefore does not show who chose the code.